**Four mistaken assumptions about Resumable Messages on Google Cloud**

Resumable Messages, in beta under the header `resumption-2026-10-08`, continues a stopped turn with a resumption token. Each assumption below fails on one Google Cloud offering.

**"JSON objects are unordered, so field position is irrelevant."**
On Claude Models on Google Cloud (Google managed), position matters once prompt caching is in use. Each request body should have `messages` earlier than `resumption`. The Python, Go, Java, and PHP SDKs follow a substitute rule: leave the order alone and send the same `max_tokens` value throughout the turn.

**"Putting `resumption` last is enough."**
The ordering rule on the Google-managed offering extends to every top-level field that changes during the turn. A client that varies `server_timeout_minutes` or `max_tokens` between requests must place those after `messages` as well, in every request body. The exception for the four SDKs applies here too, and their users fix `max_tokens` instead.

**"A longer server timeout is the safer choice for long work."**
The server timeout limits how long the API works on one request. On Claude Models on Google Cloud (Anthropic managed), a longer value can cost the token, because a request can end after 30 minutes and leave nothing to resume with. Setting `server_timeout_minutes` to a number from 15 to 29 gives the turn the chance to pause first. A response with `stop_reason: "server_timeout"` and a token is resumed like a `max_tokens` stop.

**"Large offline workloads can resume inside a batch job."**
Google Cloud batch prediction jobs on the Google-managed offering are closed to resumption tokens both ways. A request in the job isn't issued one, and it can't submit one that an earlier request received.